`build.gradle.kts` is the Gradle build file of the Claude API Java quickstart. It applies the `application` plugin, resolves dependencies from `mavenCentral()`, selects a Java 25 toolchain, adds version 3.27.0 of the Anthropic Java SDK and names `QuickStart` as the main class. Maven Central shows the SDK's current version.

```kotlin
plugins {
    application
}

repositories {
    mavenCentral()
}

java {
    toolchain {
        languageVersion = JavaLanguageVersion.of(25)
    }
}

dependencies {
    implementation("com.anthropic:anthropic-java:3.27.0")
}

application {
    mainClass = "QuickStart"
}
```